# When the response body is read: eager and deferred HTTP access in Python

Two properties in the Anthropic Python SDK expose the HTTP response behind a Claude API call, and they differ in the moment at which the body is read.

With `.with_raw_response`, available on a resource or on the client, the entire body is read as part of making the request. The exception is a method that streams its result, as happens with `stream=True`. A call such as `response = client.messages.with_raw_response.create(...)` suits code that needs headers or other metadata: `response.headers.get("request-id")` reads a header, and `response.parse()` yields what `messages.create()` would have returned.

With `.with_streaming_response`, nothing in the body is read until your code requests it. This property must be used as a context manager so that the response is reliably closed.

```python
with client.messages.with_streaming_response.create(
    model="claude-opus-5-6",
    max_tokens=1024,
    messages=[{"role": "user", "content": "Describe a lighthouse."}],
) as response:
    print(response.headers.get("request-id"))
    for chunk in response.iter_bytes():
        print(chunk)
```

Reading begins at the first call to a reading method, and these fall into three groups:

| You want | Call |
| --- | --- |
| The whole body in one step | `.read()`, `.text()`, `.json()` |
| The body piece by piece | `.iter_bytes()`, `.iter_text()`, `.iter_lines()` |
| The object the method normally returns | `.parse()` |

The word "streaming" here refers to the HTTP body. Receiving Claude's output as a sequence of events is a separate SDK feature, and `.with_streaming_response` should not be confused with it.